Cross-team regressions in a commerce agent are caught by running the whole eval suite every night and again ahead of each release. Changes passing through CI are held to three gates: pass rate measured across a few trials, cache hit rate, and cost per turn. Both practices are recommended in "A guide to the anatomy of effective commerce agents," the Anthropic article that Ali Shazal and Matthew Koen published on September 2, 2026.